**`EnvironmentWorker` memory sync options**

`EnvironmentWorker`, the SDK worker that executes tools in Claude Managed Agents (beta) self-hosted sandboxes, has two options that govern memory-store sync: the sync interval and delete propagation. Python accepts them in the constructor or in the `client.beta.environments.work.worker()` factory. TypeScript takes them in the options object given to the constructor. Go reads them from fields of `environments.EnvironmentWorkerOptions`.